**Q: MCP tunnels in Ruby: where does the relay token come from?**

It comes back in the response to the call that creates the tunnel. Version 1.75.0 (2026-09-30) of the Anthropic Ruby SDK updated the MCP (Model Context Protocol) tunnels beta so that the create response returns the relay `token`. That token is one-time, so capture it from the create response when you make the tunnel.

The same release added a `transport` object to Tunnel. It is read-only, meaning you can inspect it but not set it. Both changes belong to the MCP tunnels beta and need 1.75.0 or later.